Years of shell habit make Lukas press `Ctrl+F` to move the cursor one character forward and `Ctrl+X Ctrl+E` to open a long line in his editor. In older Claude Code versions, `Ctrl+F` was taken by "stop all background agents", which collided with that habit.

Claude Code 2.1.83 (March 25, 2026) fixed the clash. It moved "stop all background agents" from `Ctrl+F` to `Ctrl+X Ctrl+K`, so the binding no longer shadowed forward-char in readline, the line-editing convention Lukas knows. It also added the readline-native `Ctrl+X Ctrl+E` as an alias for opening the external editor, while `Ctrl+G` still worked.

If Lukas wants other keys, the same release made the actions `chat:killAgents` and `chat:fastMode` rebindable through `~/.claude/keybindings.json`. After updating, he presses `Ctrl+X Ctrl+K` to stop his background agents.